**After I added `DISABLE_TELEMETRY` to the Enterprise Admin Console's Claude Code JSON, new tasks and chats from Claude Desktop's Claude tab vanished from our metrics. I thought the Claude tab ignored that JSON.**

It ignores most of it. Tasks and chats in the Claude tab follow only the fields on the **Desktop 3P** pages and, in Claude Desktop 20.24353.0 or later, some `env` variables that reduce telemetry to Anthropic. If you use the Claude API and set `DISABLE_TELEMETRY` to `1`, your Claude Code metrics in Claude Console leave out new tasks and chats, which matches what you saw. To stop product analytics, turn on the **Block nonessential telemetry** switch on the **Telemetry & updates** page. That switch also turns off Claude Code's automatic updates.